Dynamic filtering, where Claude runs code to trim fetched pages, is the reason that `web_fetch_20260209` and newer versions of the Claude Platform web fetch tool fall outside Legacy ZDR and EFS ZDR by default. ZDR stands for Zero Data Retention, for which web fetch is otherwise eligible, subject to restrictions on Covered Models. The switch that disables the filtering is `allowed_callers`, set on the tool definition:

```json
{"type": "web_fetch_20260209", "name": "web_fetch", "allowed_callers": ["direct"]}
```